**Auto-updates are on for our Claude Desktop devices (Claude for Government), but the network blocks one of the update feed hosts. Options?**

On macOS and Windows, while automatic updates are on, your network must allow the hosts listed under Auto-updates in Claude Desktop's Required egress paths list. When your network blocks an update feed host listed there, the substitute takes two steps. Allow `releases.claude.com` in place of the blocked host, and have a tenant administrator or organization owner turn on the **Check for updates on releases.claude.com** switch on the Config page of the Claude for Government portal. Do both: the network rule and the switch go together, and you may need to involve someone with one of those two roles.